A logistics company's route-planning agent now runs on Claude Fable 5.2 without errors. The quality scores on its dashboard still date from Claude Fable 5.1, and the engineer is tempted to trust them and carry over the old settings.

The last migration step is to rerun the evals, the test cases that measure the agent's quality, and to include an effort sweep. The effort parameter controls thinking depth, and a sweep runs the same evals at several levels. It should start at `high`, the default for Claude Fable 5.2.

Fresh numbers matter because some behaviors differ without any code change. On long, multistep tasks, Claude Fable 5.2 sometimes ends a turn before the work is done, more often at `low` and `medium` effort. At `high` and above, it thinks before almost every reply. The sweep shows how each level performs on her routes.